Wedding planners using a seating-and-vendor tool stare at a blank panel while its Claude Fable 5.1 agent queries caterers, venues and guest lists. The developer has been guessing at status text from tool names, which produces labels such as "Running lookup 4."

The Claude API can deliver the model's own commentary instead. Between tool calls, Claude Fable 5.1 writes short notes on what it just found and what it is doing next, and these arrive as progress-update `thinking` blocks. To receive them, set `thinking.display` to `"updates"`. This option is in beta, so the request must carry the `thinking-display-updates-2026-08-18` header. On the client, check each `thinking` block in the response and render every non-empty one as a status line. Planners then read what the agent is actually working on.